**Where sessions started from Slack run**

When Claude starts a session from Slack, that session runs in a Claude Code cloud environment, the configuration that governs a cloud session's network access, environment variables, network secrets, and setup script. These are the same environments that serve cloud sessions launched in the browser at claude.ai/code or from the terminal with `claude --cloud`. The feature behind these Slack-started sessions is called Claude Tag.